After a merger, two property-management firms must settle on one Claude model for their tenant-messaging assistant. One firm runs on Microsoft's cloud, the other on Amazon's, and neither wants to move.

Claude Sonnet 5.5 covers both. Anthropic launched it on September 28, 2026, with the model ID `claude-sonnet-5-5`, and made it available in five places:

- the Claude API
- Claude in Amazon Bedrock
- Claude Platform on AWS
- Claude Models on Google Cloud (Google managed)
- Claude in Microsoft Foundry

The Microsoft-based firm can reach the model through Claude in Microsoft Foundry. The Amazon-based firm has two options, Claude in Amazon Bedrock and Claude Platform on AWS. If the existing assistant was written for Claude Sonnet 5, it needs testing first, because such code could break on Claude Sonnet 5.5.